# Worked example: rewriting, steering and refusing Bash calls in the Claude Agent SDK

An application wants its Python `can_use_tool` callback, which answers Claude's tool requests in the Claude Agent SDK, to follow three rules. Deletions should become archives, refused calls should be blocked, and approved shell commands should have `/tmp` changed to `/tmp/sandbox`. The `ask_user` helper represents the application's prompt UI.

```python
from claude_agent_sdk.types import PermissionResultAllow, PermissionResultDeny


async def can_use_tool(tool_name, input_data, context):
    if tool_name == "Bash" and input_data.get("command", "").startswith("rm "):
        return PermissionResultDeny(
            message="User doesn't want to delete files. They asked if you could compress them into an archive instead."
        )
    if not await ask_user(f"Allow {tool_name}?"):
        return PermissionResultDeny(message="User rejected this action")
    if tool_name == "Bash":
        sandboxed_input = {**input_data}
        sandboxed_input["command"] = input_data["command"].replace(
            "/tmp", "/tmp/sandbox"
        )
        return PermissionResultAllow(updated_input=sandboxed_input)
    return PermissionResultAllow(updated_input=input_data)
```

For `rm old.log`, the first branch suggests an alternative. The command is blocked, the message carries guidance, and Claude decides how to proceed after reading it.

If the user refuses a `Write` call, the second branch rejects it. The tool doesn't run, and Claude sees "User rejected this action" and may try another approach. TypeScript expresses the same rejection as `{ behavior: "deny", message: "User rejected this action" }`.

With an approved `ls /tmp`, the third branch copies the input, rewrites `command`, and the tool runs `ls /tmp/sandbox`. This is approving with changes: the input is modified before execution, which helps sanitize parameters, add constraints or scope access. A TypeScript callback builds `{ ...input, command: (input.command as string).replace(/\/tmp/g, "/tmp/sandbox") }` and returns it as `updatedInput` with `behavior: "allow"`.